**Malformed download requests from an MCP App**

Binary data in an MCP App download goes in the `blob` field as standard base64 with no `data:` prefix, and each item in `contents` needs a `uri` such as `file:///report.csv`. (An MCP App is the interactive UI that an MCP server renders in Claude.) Omitting the `uri`, or encoding the `blob` some other way, makes the request malformed, though these aren't necessarily the only causes. The call to `app.downloadFile`, part of `@modelcontextprotocol/ext-apps` since 1.1.2, then rejects with an error whose message includes `Invalid params for ui/download-file`.